Nadia writes firmware in one folder and maintains a documentation site in another. After updating Claude Code, she opened the list of past conversations from the firmware folder and could not see yesterday's session about the documentation site.

The list was filtered. Claude Code 2.1.108 (April 14, 2026) changed the `/resume` picker, the list for returning to earlier sessions, so that it defaulted to sessions from the current directory. Because Nadia was in the firmware folder, the picker showed the firmware sessions.

To find the other conversation, she ran the command:

```
/resume
```

With the picker open, she pressed `Ctrl+A`, which showed sessions from all projects, and the documentation session appeared among them. The default suited the days when she only wanted to continue work in the folder where she already was.